**Q: Charts showing up under my MCP metrics output in Claude Code. How to turn off?**

Turn them off in `/config`. Claude Code shows charts under metrics results that come back from Model Context Protocol (MCP) servers, a behavior Anthropic announced in its changelog on November 20, 2026. The charts are drawn by easel, a mod built into Claude Code. Anyone who would rather not see charts under MCP metrics results can open the configuration and switch them off there:

```
/config
```